**Three different kinds of "removal" for an EFS bucket**

Owners of an Amazon S3 bucket built with the Enterprise Frontier Safeguards (EFS) Terraform setup on Claude Platform can mean different things by removal, and each has its own procedure.

**Removing Anthropic's access.** Read "Stop using your bucket" in Anthropic's documentation, then destroy just the seven roles and their policies. Reuse the original region and values, including `user_profile_id` if you applied with it:

```bash
AWS_REGION=us-east-1 terraform destroy "-target=aws_iam_role.anthropic" \
  "-target=aws_iam_role.transcripts_and_review" \
  -var "bucket_name=<bucket name>" -var "organization_id=<organization id>" \
  -var "region=us-east-1"
```

Warnings about `-target` are expected. The bucket, lifecycle rules and KMS key survive, so transcripts and review files go on expiring, while retained data remains until you delete it. Applying again with the same values brings the roles back.

**Removing resources from Terraform's management.** Run `terraform state rm` on each one first. Simply deleting a block is destructive: `prevent_destroy` shields the key, bucket, bucket settings and bucket policy from deletion or replacement, `terraform destroy` included, but only while their blocks are present. Without its block, a resource is destroyed on the next apply.

**Removing one review file now.** Delete every version of it. An ordinary delete leaves a noncurrent version for another `review_expiry_days` period (3 days at most for a summary). Lowering that variable is a blunt substitute, since it affects all existing files and must stay at least 8 days above the case response time, which Anthropic supplies.

These powers are not confined to the Terraform operator. The account root administers the key, which has a 30-day deletion window, and anyone able to create IAM roles or holding wide S3 and KMS rights can delete files or cut off Anthropic's access.